**When a failed tool call in Claude Code needs no fix from you**

A call that Claude makes to a tool can fail partway through a task, and in most cases Claude sorts out the problem without help. Claude Code classes these failures as tool errors, because their origin is one of Claude's tool calls. Most of them require no action from the person running the session. The exceptions have specific remedies: a tool passed to `--permission-prompt-tool` that returns an unreadable answer, for instance, has to be changed to return the expected format.